**Q: I've been regex-matching permission-denied text to work out why something was refused. Is there a structured way in the Claude Agent SDK for TypeScript? I'd also like to know when auto mode blocks a workflow agent.**

Both are available as structured data. Version 0.3.178 of the Claude Agent SDK for TypeScript added typed denial reasons to permission-denied advisory messages. The reasons it named were `safetyCheck` and `asyncAgent`, and they let SDK consumers match denial causes programmatically, so your code can check the reason instead of parsing prose.

For workflow agents, version 0.3.199 added a `blocked` field to `workflow_agent` progress events. It indicates when an agent was blocked by the auto-mode safety classifier. Use 0.3.199 or later if you need both signals.